**Re-sync and Check for updates**

**Re-sync** is the button that delivers a fix for a repository-synced plugin in a Claude Team or Enterprise organization; the button may read **Check for updates** instead. It is reached by opening the plugin's marketplace (the repository or catalog that plugins come from) under **Marketplaces** in **Organization settings**. Before selecting it, an Owner fixes the plugin in the repository and pushes to the default branch. This is the repair route because reverting isn't available for synced plugins.